Four endpoint pairs in the Compliance API for Claude Enterprise cover files, artifacts, and project documents. Each pair has one endpoint for content and one for metadata only:

| ID origin | Content | Metadata |
| --- | --- | --- |
| `files` or a `project_file` attachment | Download file content | Get file metadata |
| `generated_files` | Download a Claude-generated file | Get generated-file metadata |
| `version_id` in `artifacts` | Download artifact content | Get artifact metadata |
| `project_doc` attachment | Get project document content | Get project document metadata |

Where the ID came from selects the row.